**Q: I sent Claude a prompt in the Bedrock playground and it replied straight away. Are we good to deploy the Claude Office add-in?**

One reply isn't enough. The `claude-for-msft-365-install` setup guide explains that AWS finishes the Marketplace subscription in the background, so a first prompt can answer even if the subscription then fails, for example when the account has no valid payment method for AWS Marketplace.

Signed in as an admin with the Marketplace subscription permissions, pick a Claude 4.5+ model (Opus 4.7+ or Sonnet 5 for Outlook) in the Bedrock console for your region, submit the use-case details if asked, and send a test prompt in the playground. Send a second prompt 15 minutes later and confirm it also gets a reply. Repeat once for each model users should be able to pick.